**Someone planning costs writes:** I'd like to split $10 across a multiagent session: $7 for the researcher thread, $3 for the summarizer. Where do the per-thread numbers go?

**Answer:** There is no field for them. In Claude Managed Agents, a multiagent session has a single session budget (beta), and all its threads draw on it; per-thread caps don't exist. You set `"amount": "1000"` once, in cents, when creating the session, and either thread may consume any share of it.

What does vary by thread is the price. Each thread's consumption is priced at the public list rates of the model that serves that thread, so two threads on different models can use up the shared $10 at different speeds.